Thinking blocks from the Claude API carry a signature that has to be saved in full and returned unchanged. Streaming code needs care here: assemble the message using the SDK's helper so that the `signature_delta` event isn't lost. If the signature goes back truncated, altered, or empty, the request fails with a 400 `invalid_request_error` and this message:

```text
messages.{i}.content.{j}: Invalid `signature` in `thinking` block
```